Getting as many as 300k output tokens from a Claude model takes three things: the Message Batches API, a supported model, and the beta header `output-300k-2026-03-24`. In the Opus family, support covers Claude Opus 4.6, Claude Opus 4.7, Claude Opus 4.8, Claude Opus 5 and Claude Opus 5.5. Claude Sonnet 4.6, Claude Sonnet 5 and Claude Sonnet 5.5 also qualify, as does Claude Haiku 5.5. The models named for this beta do not include Claude Fable 5.